**Blocking every HTTP method to a host in Claude Tag**

A `PROPFIND` request isn't stopped by a Claude Tag block entry that spells out `GET`, `HEAD`, `POST`, `PUT`, `PATCH`, `DELETE` and `OPTIONS`. Those seven are the only values the list accepts, and a block entry (a Bundle's domain entry with `{"type": "block"}` as its `action`) reaches no further than the methods named. Complete coverage comes from sending `"methods": null` inside `match` rather than a list. This applies to the Claude Tag API, which is in beta and available to Claude Enterprise organizations only.